An eval can end up punishing models that follow instructions and rewarding ones that ignore them if its scoring function has drifted from its prompts. One case is a prompt that requests an explanation while only the final number gets checked. Another is a prompt worded "reach at least threshold X" paired with scoring that fails an answer equal to X. Reading a few prompts next to their graders is how Claude looks for this mismatch, following the "Prompt-grader agreement" check in the eval-audit-and-sweep skill's `audit.md` (anthropics/cwc-workshops).